The M&A module group in the corporate-legal plugin's practice profile holds four kinds of settings that the `/corporate-legal:customize` skill can adjust. These are materiality thresholds, expressed in contract value, headcount and revenue; the data room platforms that are trusted; the trust level for AI bulk review (Luminance / Kira); and the cadence of deal-team briefings. The plugin is published in Anthropic's GitHub repository anthropics/claude-for-legal.